The protocol errors defined for the OAuth endpoints that Linked billing uses also apply to signing in with Claude, a Beta Service, apart from the errors that concern billing. Sign-in then sets its own handling for some cases. For `access_denied` on the redirect, say that the sign-in didn't complete and offer another login method. For `invalid_grant` on a refresh, which signals an expired or no longer valid refresh token, sign the person in again.